Version 25 is the lowest JDK release that the Claude API quickstart for Java asks for, and newer releases also qualify. Either Maven or Gradle can serve as the build tool, provided it is on the `PATH`. With those in place, the program that calls Claude through the Anthropic Java SDK goes into the Java source directory, typically `src/main/java/`, under the name `QuickStart.java`.

```bash
mkdir -p claude-quickstart/src/main/java
cd claude-quickstart
```